A marketing lead watches the engineers get help from an AI agent in their chat channels and asks whether companies plan to use such agents beyond code. Firecrawl, which uses Claude Tag, Anthropic's agent for team channels, described its plans in an Anthropic case study. Its next step at the time was still technical: the team was building more systematic pull request testing. The wider use was stated as a wish, by cofounder and Chief Growth Officer Eric Ciarla: "I would like to extend the workflows that help across the company, from gathering research to preparing launch material and answering questions about our data." Those three kinds of work were his examples of where he wanted the workflows to go.